# Several hooks on one event in the Claude Agent SDK

Hooks are callbacks that the Claude Agent SDK runs when an agent event occurs, and one event can have many of them. The `hooks` option maps an event name such as `PreToolUse` (before a tool call) to a list of entries. In Python each entry is a `HookMatcher`. The following options attach three separate checks, where `authorization_check`, `input_validator` and `audit_logger` stand for callbacks that you write:

```python
options = ClaudeAgentOptions(
    hooks={
        "PreToolUse": [
            HookMatcher(hooks=[authorization_check]),
            HookMatcher(hooks=[input_validator]),
            HookMatcher(hooks=[audit_logger]),
        ]
    }
)
```

The TypeScript equivalent uses plain objects: `hooks: { PreToolUse: [{ hooks: [authorizationCheck] }, { hooks: [inputValidator] }, { hooks: [auditLogger] }] }`.

None of these entries sets a matcher. A matcher is the optional pattern tested against the event's target, such as the tool name. When an entry leaves it out, the callback is triggered with no filtering by tool name, so all three checks above see every `PreToolUse` tool call.

The list can look like a pipeline, but it does not behave like one. When the event fires, the matching hooks run in parallel, and they may complete in any order. `audit_logger` might finish before `authorization_check` even though it appears last. Each callback should therefore act independently and should not count on another having already run.

The hooks can also disagree about permission. One might return `permissionDecision: "allow"` while another returns `"deny"` for the same call. For permission decisions the most restrictive result applies, so the outcome depends on what the hooks decided, not on which of them finished first.